The founders of a subtitling startup have drawn up a two-part roadmap. First comes a glossary-aware chat helper on the Messages API. Later comes an episode-processing agent on Managed Agents. They want one platform where SDK helpers can execute their glossary and timing functions in both products.

The relevant feature is the tool runner, the SDK helper that runs a developer's tools when Claude calls them. Two platforms list it for both APIs:

| Platform | Messages API | Managed Agents |
| --- | --- | --- |
| Claude API | Beta, all models | Beta, all models |
| Claude Platform on AWS | Beta, all models | Beta, all models |

Either one fits the roadmap. For the second product, the helper is the session tool runner in the Python, TypeScript and Go SDKs. It handles the session's custom tool calls, and the session runs the agent loop itself.